**The dish is further down the menu editor**

A restaurant chain's agent updates prices in a point-of-sale back office where desserts sit below the visible rows. The developer needs to know what arrives when Claude Opus 5.5 wants to roll the mouse wheel. With the computer use toolset (`computer_toolset_20260801`) on the Claude API, it is a `tool_use` block for the `scroll` member:

```json
{
  "type": "tool_use",
  "id": "toolu_01Yc5h8UmZ2xNv4qA7bP9fRd",
  "name": "scroll",
  "toolset_name": "computer",
  "input": {
    "coordinate": [500, 400],
    "scroll_direction": "down",
    "scroll_amount": 3
  }
}
```

This asks for three wheel clicks downward at the point 500, 400 in screenshot pixels. `scroll_amount` counts wheel clicks, and `scroll_direction` can be `"up"`, `"down"`, `"left"` or `"right"`. Without `coordinate`, the scroll happens at the current cursor position. The application performs it and should dispatch on `toolset_name` and `name` together.